**Code review: a Python usage logger for Claude API responses with thinking**

The submitted function takes the `usage` object of a Claude API response as a plain Python dictionary and totals the billed output.

```python
def billed_output(usage):
    thinking = usage["output_tokens_details"]["thinking_tokens"]
    return usage["output_tokens"] + thinking
```

**Comment 1: thinking is counted twice.** Thinking is the reasoning Claude does ahead of its answer, and `output_tokens` already contains all of it. `thinking_tokens` is a portion of that billed total. Given `output_tokens` of 505 and `thinking_tokens` of 163, this function reports 668 when the billed number is 505. Suggested version:

```python
def split_output(usage):
    billed = usage["output_tokens"]
    thinking = usage["output_tokens_details"]["thinking_tokens"]
    return {"billed": billed, "thinking": thinking, "other": billed - thinking}
```

**Comment 2: streaming order.** Our streaming path must not look for the thinking count early. In a stream, `output_tokens_details` is delivered only with the final `message_delta` event, so call `split_output` after that event arrives.

**Comment 3: the log understates some responses.** Neither `output_tokens` nor `thinking_tokens` includes compaction summaries, advisor calls, or attempts made before a server-side fallback. The API reports those other model calls as entries in `usage.iterations`. Log that field as well, and don't add a thinking column for it, since the entries carry no thinking count.

**Comment 4: compare against the request limit.** Record each request's `max_tokens` beside `billed`. That parameter is a hard limit covering thinking plus text, and an answer gets cut off when it is set too low. Our tool loop sends several requests, each with a limit of its own, so log one row per request.